**Getting a 403 when I create a self-hosted environment through the API. What's blocking it?**

*The error says `self-hosted runners are disabled by your organization's policy`.*

An organization setting is still off. The call that creates a Claude Code self-hosted environment, a POST to `https://api.anthropic.com/v1/code/runners/self-hosted/pools`, fails with a `403` `permission_error` carrying that message until an Owner turns on **Allow self-hosted environments** for the organization. Ask someone with the Owner role to enable it, then send the request again. Self-hosted environments, where cloud sessions run on a runner image you build and maintain, are in public beta and available on Team and Enterprise plans.